**Cost in the no-project row from project chats**

Even when people chat inside projects, a Usage and Cost Analytics API report grouped by project and project tag can show cost in rows that have no project ID. This is expected in the beta feature (header `analytics-usage-cost-2026-08-24`). One cause leaves the chat's own messages under their project while part of a run's cost lands in the no-project rows: claude.ai Research, which does this on each run.